**"A classifier definition is not valid": which copy do I fix?**

*I edited a classifier on my branch, and the Claude Approvals check now reads "A classifier definition is not valid". Do I need a separate pull request to repair it, and where's the actual error?*

Fix the classifier definition in the same pull request; no separate one is needed. The refusal messages appear under **Policy files in this change** in the summary of the check. The same advice applies when the title is **This change breaks a policy file** and a policy file names the classifier. Claude Approvals is the check on GitHub pull requests that reports who still has to approve, and both of these titles point at the pull request's own changes.